**Reviewer here. A PR moving one subpackage to the Anthropic Python SDK 1.x also modifies `uv.lock` and `pyproject.toml` in the repo root. Scope creep?**

No, those edits belong in the PR. During an `anthropic` 0.x to 1.x upgrade, dependency manifests and lockfiles at the project root are in scope as soon as any code beneath them is. The files that count are:

- `pyproject.toml`
- `requirements*.txt`
- `setup.py` / `setup.cfg`
- `Pipfile`
- `uv.lock`
- `poetry.lock`

Upgrading a single subdirectory therefore brings in whichever of these the repository has at its root. The author should state that inclusion when the scope of the upgrade is confirmed.